Interrupted twice by students at his door, a criminal defense professor fears that his setup answers no longer agree. Early on he chose strict approval of every draft, and later he described reviewing work informally at case rounds.

The `cold-start-interview` skill of the legal-clinic plugin, in Anthropic's claude-for-legal repository, includes a check for this. Before committing the practice profile (the clinic's saved settings) to the plugin config, Claude is told to re-read every captured answer in order and catch three problems:

1. **Contradictions between answers.** Claude surfaces both and asks which governs, as with his "formal review queue" versus "lighter-touch, through case rounds."
2. **Drifted specifics.** For names, court references or dates that changed, Claude confirms final values.
3. **Skipped gaps.** For practice areas without templates, unpopulated flag triggers or a handbook promised but not uploaded, Claude offers to complete them now rather than leave them for `--redo`.